A kiosk-monitoring service already has a custom tool called `screenshot` that grabs a camera frame. After the developer adds desktop control, her router sends Claude's desktop captures to the camera code. It also looks for an `action` field that isn't there.

With the client toolsets on the Claude Messages API (`computer_toolset_20260801` and `browser_toolset_20260801`, each a fixed set of member tools that her application runs), Claude calls a member through a `tool_use` block. Its `name` is the member name, its `toolset_name` is `computer` or `browser`, and its `input` holds that member's parameters with no `action` field.

She should dispatch on the pair, as in this Python sketch over a block parsed as a dictionary:

```python
key = (block.get("toolset_name"), block["name"])
handlers[key](block["input"])
```

Name alone is ambiguous, because a custom tool might share a member's name and both toolsets share names such as `screenshot`.